`isPrivate` is a boolean flag in the message payload of the Zoom Video SDK for Web that marks a chat message as private. The React `Chat` example in the Zoom plugin (anthropics/knowledge-work-plugins) reads it twice when rendering each message: once to add a `private` CSS class to the message element, and once to show a "(private)" badge after the sender's name.

```typescript
<div key={msg.id} className={`message ${msg.isPrivate ? 'private' : ''}`}>
  <span className="sender">{msg.sender.name}</span>
  {msg.isPrivate && <span className="private-badge">(private)</span>}
```